`bar-prep-questions` is a skill in Law Student, a plugin in the Claude marketplace. It gives bar prep questions in MBE (Multistate Bar Examination) or essay form, targeted at the student's weak subjects and bar jurisdiction. The skill tracks the questions that the student misses and comes back to the patterns in them. Its description says to use it when the user says phrases such as "bar prep", "MBE questions" or "practice essay".